A moving company's owner wakes to a pile of overnight inquiries and wants one report that shows where each stands.

The speed-to-lead skill in Anthropic's Small Business plugin defines such a report, called the digest, for scheduled runs. Under its heading, the opening line is:

```
<count> inquiries · median time to draft <time> · oldest draft waiting <time>
```

Four sections follow in a fixed order:

1. 🔥 Leads that need the owner now, each with an action and the channel and time at which the page went out.
2. ✎ Replies that are drafted and waiting for approval.
3. ⚑ Messages held with no draft, each with a channel on file to verify by.
4. ✓ Replies approved and sent since the last digest, with the meeting time if one was booked.

The digest ends with anything that was unavailable during that run.